**Opus 4.8 in Claude Code 2.1.154**

Opus 4.8 arrived in Claude Code with version 2.1.154 on May 28, 2026. It defaulted to high effort, and `/effort xhigh` was the level offered for the hardest tasks. Fast mode on Opus 4.8 became available in the same release at a fraction of its previous cost: 2x the standard rate in exchange for 2.5x the speed.

```text
/effort xhigh
```